**Why counting prompts and answers underestimates context use**

Adding up the messages sent to Claude and the answers it returned can leave out one consumer of a model's context space. With `display` at `"omitted"`, the default on many Claude models, the reasoning comes back as blocks that have a signature and no text, which makes it easy to overlook. That reasoning is the Claude API's thinking feature, and it counts against the model's context window. To check whether Claude thought on a request and how many tokens went to it, look for `thinking` blocks in `content` and read `usage.output_tokens_details.thinking_tokens`.